**Three separate questions behind one opt-in on Amazon Bedrock**

A company that offers zero data retention (ZDR) to its end customers through Amazon Bedrock answers three questions: whether the AWS account is approved, whose traffic runs in it, and which models are covered. An answer to one doesn't settle the others.

The first question belongs to Anthropic, which has to approve the AWS account before it can opt in. The approval says nothing about end customers. It can take a few minutes after the terms are accepted, and the Anthropic account team is the contact if more than an hour passes. From the AWS CLI, `aws bedrock get-trusted-access-program` must report the status `eligible`.

The second question belongs to you. You check and mark eligible end customers in a step of their own. An opted-in account applies ZDR to everything it sends to the models in AWS's program, so it can't hold mixed traffic. Your company's own usage and ineligible end customers go to a different account that stays out of the program. When that traffic is gone, opt in and look for the status `enabled`:

```bash
aws bedrock put-trusted-access-program-account-enrollment \
  --program-identifier anthropic-zdr-platform \
  --opt-in enabled \
  --region us-east-1
```

The third question arises because AWS's program might leave out some models that your Anthropic terms cover. Before you set the account's retention mode, test each model with the request under "Check a model's effective mode and allowed modes" in AWS's data retention guide. The request is available on the `bedrock-mantle` endpoint alone. Claude Fable is the exception to this check: if the account or project serves it, leave the mode as it is and contact the account team.